One hundred credentials is the point at which a Claude Tag Bundle stops accepting new ones through the Claude Tag API (beta, Claude Enterprise organizations only). Credentials added by people use up the same allowance: if people added 30, the API can add 70 more. Once the Bundle is full, `POST /credentials` under that Bundle's URL fails with `400` and the code `credential_limit_exceeded`.